Month-end reporting at a mid-sized lender involves a dozen linked steps, and the operations lead has seen automation stall halfway whenever the data gets complicated. She wants to know whether a model can carry such a job through smoothly, beyond merely completing it.

A customer quoted on Anthropic's Claude for financial services page addressed that distinction for Claude Fable 5. What stood out, the customer said, "isn't just that it can execute multi-step workflows, but how little friction there is along the way." The same customer said that, compared to other models, Claude Fable 5 "showed an emergent ability to pull complex data and perform with an efficiency that wasn't previously possible." Both points are that customer's observations, and the quote does not name the other models used for comparison.